Fearing a surcharge on very large prompts, a game studio's tools engineer wrote a script that slices the engine codebase into small pieces before sending it to Claude Opus 5.6 for review. Bugs that span several files keep slipping between the slices.

Pricing gives no reason to slice. On the Claude API, Claude 4.6 and later models, along with Claude Mythos Preview, offer the whole 1M token context window at standard rates. A 900k-token request and a 9k-token request have the same price per token. At Claude Opus 5.6's base input price of $4 per million tokens, 900k input tokens cost $3.60.

Discounts carry over too: prompt caching and batch processing apply at their standard rates anywhere in the window. The exception is Claude Haiku 5.5, which charges more when a prompt exceeds 100,000 tokens.